The Claude Desktop zip export, which Claude for Government users can use to move to a new computer if their organization allows it, does not carry everything. Some data stays behind, such as sign-ins, connectors, and folders you added to a project or task. A connector is what lets Claude reach another service, for example Microsoft 365. Those three items are examples of what is left, not a complete list.